Feedback is most useful when a reader can grasp the context and act on it without going back to the submitter with more questions. To reach that level of detail, the TRES Finance plugin for Claude Code instructs Claude to put category-specific follow-ups to the user in a conversational tone, no more than one or two per turn, leaving out questions whose answers were already given so that the exchange does not become an interrogation. These instructions make up Step 3 ("Dig Deeper") of the plugin's feedback skill, `tres-request-skill-update`.